**The staging app lost its customer too**

A tester at a car dealership lead-response product noticed that a pilot dealer had vanished from the staging environment, minutes after an admin disconnected that dealer from production. The admin had clicked **Unlink** at the top right of the dealer's profile in the Claude Console.

That button did what it's meant to do. In Linked billing (Claude Platform OAuth, a beta service), **Unlink** on the User profiles page, whether picked from a profile's row menu or from the top right of the profile's own page, ends the profile's connections to all of your apps. Test apps are included.

It suits a dealer that is leaving entirely. To end the connection to one app alone, use **Unlink** under **Linked customers** on that app's **Overview** tab. Restoring staging means sending the dealer to approve again with the existing profile.